Before committing to Claude for a crossword-hint app, a solo Java developer wants the smallest possible test that a request goes out and an answer returns.

With the Anthropic Java SDK, that takes three builder settings and one call to the Claude API. `MessageCreateParams`, `Model` and `Message` are all imported from `com.anthropic.models.messages`.

```java
import com.anthropic.models.messages.Message;
import com.anthropic.models.messages.MessageCreateParams;
import com.anthropic.models.messages.Model;

MessageCreateParams params = MessageCreateParams.builder()
    .maxTokens(1024L)
    .addUserMessage("Hello, Claude")
    .model(Model.CLAUDE_OPUS_5_6)
    .build();

Message message = client.messages().create(params);
```

The token limit is written as a long, hence the `L` in `1024L`. `addUserMessage` supplies the prompt, and `model` selects `Model.CLAUDE_OPUS_5_6`. The `client` variable is an `AnthropicClient`, for example one made by `AnthropicOkHttpClient.fromEnv()`. The returned `Message` contains Claude's reply.